**Studying the hardest cases seems the most efficient way to improve a Claude app on its eval. What goes wrong if train is just the bottom of the baseline ranking?**

Two things. First, the analyzer, which reads train transcripts and proposes changes, sees nothing but pathological cases, so it tunes the app for the tail. Second, cases picked for their low scores regress toward the mean when re-run regardless of what you changed, so train rises partly on its own.

The signature is a healthy gain on train next to a flat score on test, the slice the analyzer never reads. Draw the split at random instead, stratified by `tags[0]`, and make train big enough to contain failures. The analyzer can still focus on those.